**Where to look, in order, after API reads of a flagged message fail**

Two fallbacks exist for a flagged message that stays unreadable through the Safety Cases API, and they have an order. Your own logs come second and are used when there is no Transcript. Before turning to them, check whether the workspace has a Case bucket; if it does, search there for the message's Transcript. You don't have to guess at its location, because the Safety Case file records it in the field `transcripts[].object_key`.